The address that traffic leaves from matters when a Claude Enterprise organization deploys an MCP tunnel and restricts access by IP. That egress address, belonging to either the deployment or its forward proxy, has to be added by an Owner to the organization's IP allowlist. Organizations without an allowlist skip this. All deployments share the firewall prerequisite, which is to permit DNS along with outbound TCP 443 toward the required hostnames.